**In-App Surveys in Claude Enterprise**

Claude Enterprise includes a feature called in-app surveys, which is now generally available. An in-app survey asks the members of an organization's team how Claude is helping them, and it does so inside Claude itself. The organization's admins choose the questions and decide who gets them.

For a member, the survey takes the form of a short card. The card is timed to a natural break in the person's work, and that break differs by where the person is using Claude. In chat, the card comes after a reply. In Cowork, it appears between tasks. In Claude Code, it shows up after Claude finishes responding.

Anthropic supplies a set of default questions, and their focus is value. One default question asks about the most valuable thing someone has done with Claude recently. Another asks what would break or slow down first if the team lost access tomorrow. The first question looks back at a recent result, while the second asks the member to picture work without Claude. These two are examples of the defaults, which admins are free to change.